A newsroom's research desk has a lead agent with three helpers: a fact checker, a transcriber and a summarizer. A developer adds a translator by sending a list containing only that helper, and the other three vanish from the configuration.

The cause lies in how Claude Managed Agents (beta) merges updates. When both the stored `multiagent` block and the update use the `multiagent_20261001` type, omitted settings are kept, but a `predefined_agents` list (the agents named under `subagents` or `workflows`) is not appended to. The list that is sent replaces the stored list, so the developer has to send all four helpers.

A second case also replaces instead of merging. A setting sent with a new `type`, such as `{"type": "disabled"}`, replaces the stored setting, and the fields it leaves out take their defaults.